**Q: With the merge opt-in on, the Claude apps gateway egress allowlist locks down all outbound traffic from the Claude Desktop Code tab, web fetches included. Correct?**

Not for web fetches. Take a Claude Desktop Code tab session under a Claude apps gateway `cli` policy, with `parentSettingsBehavior: "merge"` set so that Claude Code accepts the settings Desktop passes it. The egress allowlist then limits shell commands where the sandbox runs. `WebFetch` is treated differently: the allowlist allows the hosts it lists and doesn't block other hosts. Without the opt-in, Claude Code can ignore those parent settings when an admin source supplies managed settings, and the session then loses the allowlist.